**Same replica count, so why is the new pod `Pending`?**

*I didn't scale anything. I changed a setting on our Claude Enterprise MCP tunnel with Helm, the cluster is pretty full, and the new pod stays `Pending`.*

A rollout adds a pod, so check that the cluster has room for that additional pod. That is the check for a new pod in `Pending`.

If the pod later moves to a status that has no specific fix, let Kubernetes tell you what's wrong:

```bash
kubectl -n mcp-tunnel describe pod <pod>
```

Correct what the output names and then apply the change. Use your own install name if it isn't `mcp-tunnel`. Treat the stall as urgent, since the old pods serve only until they restart.